**Trying to protect one endpoint in a shared workspace**

A freight logistics company runs route planning, invoice parsing and a driver help bot from one Claude Platform workspace. Its developer wants only the route planner's encrypted prompts and responses written to the company's own bucket, and she expects to mark those calls one at a time.

The feature she is setting up is Enterprise Frontier Safeguards (EFS), a beta Zero Data Retention offering for eligible organizations that use Claude's most capable models. On Claude Platform, its unit is the whole workspace. Once EFS takes effect for her workspace, it applies to every request to every model there, so invoice parsing and the help bot come under it together with the route planner. If she wants the other two services outside EFS, they need to run in a separate workspace.